**Worked example: rating the Northwind account in Claude Cowork**

A customer success manager needs to know how healthy Northwind is and what to do about it this week. This is the account tracking use case for Sales in Claude Cowork: usage data, support tickets, NPS (Net Promoter Score) responses and the success plan go in, and a summary comes out with a green, yellow or red rating and two actions for the week.

She first drags three files into one folder on her machine:

```text
Accounts / Northwind / health
  usage-export-apr.csv
  success-plan.docx
  nps-responses-q1.csv
```

Pointing Cowork at this folder makes it the working folder. Cowork will read these files and write the health summary back beside them. Having the success plan and the usage export there matters, because the rating is then measured against the goals she agreed with Northwind.

Her prompt names all four sources in one sentence: usage data, open Zendesk tickets, NPS responses and the success plan. Each stands for a different view of the account, namely product, support, sentiment and goals, and naming them together has Cowork weigh all four instead of leaning on one dashboard.

Two additions improve the draft. She has an earlier summary whose layout she likes, so she drops it into the folder, and Cowork matches its structure and voice. She also adds "flag anything you're not confident about" to the prompt. When the summary appears in `Accounts / Northwind / health`, she reads the flagged points first.